**Fast Decision Tree: missing engagement data and a closed channel UI**

The Fast Decision Tree in the Zoom plugin's Contact Center runbook, in Anthropic's knowledge-work-plugins repository, maps symptoms of a Zoom Contact Center integration to likely causes. If a Contact Center app has no engagement data, the tree points to missing SDK `config` capabilities or the wrong runtime context. If the channel UI does not open, it points to an invalid `entryId` or `apiKey`, missing init, or a wrong service/channel mapping.